**Tool loop review when server and client tools are combined**

The tool loop check is a Claude Opus 5.6 migration step with a single condition: your Messages API application uses both server tools and client tools. When it does, go through the loop that processes tool calls and confirm it behaves correctly on `claude-opus-5-6`. All ten starting models share the step, from Claude Opus 4.1 through Claude Opus 5.5 and from Claude Sonnet 5 through Claude Sonnet 5.6.